# Worked example: an implanted device on the 510(k) pathway

Suppose a protocol writer uses the clinical-trial-protocol skill from Anthropic's anthropics/healthcare repository for a hypothetical implanted device that runs on a battery, has firmware and follows the 510(k) pathway. Step 3 of the skill directs Claude to write the device version of subsection 6.1 with the following content.

Because of the pathway, the text names the predicate device that the implant is compared with, its manufacturer and its K-number (the predicate's 510(k) number). A substantial equivalence rationale follows, built on similar intended use, similar technological characteristics such as materials, design and energy source, and similar performance data. If the implant used a different material from the predicate, that key difference would be listed with a justification that it does not affect safety or effectiveness.

The detailed description gives physical characteristics such as size and weight, all materials that touch tissue or blood, and each component with its function. Principle of operation explains how the implant works at a technical level, while mechanism of action explains how it produces its clinical effect. The power source and the firmware version and key functions are included only if applicable, and both apply to this implant.

Next come the intended use and a summary of the Instructions for Use (IFU). That summary moves from patient selection (indications, contraindications, warnings and precautions) to pre-procedure requirements, the procedure steps, post-procedure care, and device settings or parameters.

Training requirements complete the device version. They cover investigators, site staff and certification, and proctoring if applicable.